**Q: Which Clay and Apollo tools does lead-triage call for enrichment?**

The lead-triage skill in Anthropic's small-business plugin enriches HubSpot leads that have no associated company by looking up their business email domain, once the owner has agreed to spend the credits.

With Clay, it calls `find-and-enrich-company` per domain and reads industry and employee count from the returned company data points. When the Clay connector offers `find-and-enrich-list-of-contacts` for the whole set, the skill batches through that tool.

With Apollo, it calls `apollo_organizations_enrich` per domain and reads two fields, `industry` and `estimated_num_employees`. Either way, the industry and headcount values are then used to score company fit.